**Too many GitHub accounts, or too many repositories in one, for a Bundle**

Each Bundle has a ceiling on the number of GitHub accounts in which it holds access, and another on the repositories it reaches within a single account. Crossing either ceiling yields the same `400` code as exceeding the entry cap, whose message is:

```text
a list to which the update adds an entry holds at most 1000 entries; `owner/*` in `repositories` grants a whole GitHub organization
```

That shared code in the Claude Tag API (beta; Claude Enterprise organizations only) is `repository_limit_exceeded`, and the message text tells you which limit the request hit.